Before the daily stand-up, a scrum master wants to list the work in the team's running sprints on Jira Cloud without looking up sprint numbers each time a new one starts.

JQL, Jira's query language, offers functions for this. The jira-api skill in the claude-tag-plugins repository lists the sprint functions `openSprints()`, `closedSprints()` and `futureSprints()`. For issues it gives `linkedIssues("PROJ-1")`, `issueHistory()`, `watchedIssues()`, `votedIssues()` and `parentEpic("PROJ-1")`. For versions it gives `latestReleasedVersion("PROJ")`, `unreleasedVersions()` and `earliestUnreleasedVersion("PROJ")`. Here `PROJ` is a placeholder project key and `PROJ-1` a placeholder issue key, both replaced with real ones.

The stand-up query pairs the `sprint` clause with the first function:

```
project = PROJ AND sprint IN openSprints()
```

At planning time, swapping in `futureSprints()` or `closedSprints()` points the same query at upcoming or finished sprints.